**The five statuses of a task in MCP Tasks**

MCP Tasks is an extension to the Model Context Protocol that lets a server answer a long-running request with a durable handle, called a task, instead of blocking. Every task reports one of five statuses.

- `working` means that the operation is in progress.
- `input_required` means that the server cannot continue without input from the client. What it needs is listed in `inputRequests`.
- `completed` means that the operation finished, and the `result` field holds the final output.
- `failed` means that a JSON-RPC error occurred during execution, and the `error` field gives the details.
- `cancelled` means that the operation was cancelled, although cancellation is not always honored.

Three of these statuses are terminal: `completed`, `failed`, and `cancelled`. Once a task arrives at any of them, its state does not change again. The other two, `working` and `input_required`, are not terminal.

A client learns the status by calling `tasks/get`. The server answers each such poll with the task's current state. For a `completed` task the server includes the `result` field, and for a `failed` task it includes the `error` field.

The caveat on `cancelled` comes from how cancellation works. When a client sends `tasks/cancel`, the server acknowledges it with an empty result and honors the request when possible. Cancellation is cooperative, so the acknowledgment is no promise that the work stops. A task that a client asked to cancel may still end in a terminal status other than `cancelled`, which means `completed` or `failed`.